`tracing` and `opentelemetry-0_33` name the two observability routes of the Anthropic Rust SDK, which is in beta. `tracing` is the crate that the SDK logs through. To see each request and response, add a subscriber such as `tracing_subscriber::fmt::init()` and run the program with `RUST_LOG=anthropic=debug`. `opentelemetry-0_33` is a Cargo feature. With it enabled, the SDK emits one span for each request to the OpenTelemetry tracer provider that your application registers.